**No refresh token for your earliest customers?**

An app in Claude Platform's Linked billing beta may hold no refresh token for the customers who linked first. To get one, send each of them through approval again, leaving their existing link in place rather than unlinking beforehand. The gap arises when customers link while the setting that lets the app ask for refresh tokens is still off, so enable it ahead of linking. That setting is **Offline access**.